**Q: Hi! I'm new to Managed Agents and poking around the Anthropic Terraform provider. The web fetching tool seems to have more settings than the file tools do. What does the agent data source show me for it?**

It shows six read-only attributes. The provider, which is in public beta, has a data source named `anthropic_beta_agent`, and the config you mean is `tools.agent_toolset_20260401.configs.web_fetch`:

- `allowed_domains` (List of String)
- `blocked_domains` (List of String)
- `enabled` (Boolean)
- `max_content_tokens` (Number)
- `permission_policy` (Attributes), the permission policy for tool execution
- `url_sources` (Attributes), which says which sources contribute URLs that the tool may fetch

By comparison, the `grep` and `read` configs have only `enabled` and `permission_policy`, so `web_fetch` carries four more attributes than they do.